A growth engineer at a ticketing marketplace learned on Monday that checkout had been underperforming for days. He wants automatic warnings next time and needs to decide what should trigger them.

For metrics that require immediate attention, the metrics-review skill in Anthropic's product-management plugin (anthropics/knowledge-work-plugins on GitHub) describes three kinds of alert. A threshold alert fires when a metric drops below or rises above a critical threshold; the skill's examples are error rate > 1% and conversion < 5%. A trend alert fires when a metric shows a sustained decline over multiple days or weeks. An anomaly alert fires when a metric deviates significantly from its expected range. The engineer could put a threshold alert on checkout conversion, add a trend alert for a slide like the one he missed, and use an anomaly alert for values far outside what is expected.